# How to add a multi-line text field to a Claude Code mod

A Claude Code mod that collects a note or a commit message needs more than the single line an `Input` element holds by default. These steps use JavaScript.

**1. Set `rows` to 2 or more.**

```javascript
const noop = () => {} // replace with your own callback

Input({
  key: 'note',
  label: 'Note',
  placeholder: 'Write a note',
  rows: 4,
  onSubmit: noop,
})
```

**2. Check where the mod will run.** The `rows` prop needs Claude Code v2.1.301 or later. The terminal and the Desktop app draw the rows. In the VS Code extension, and on versions before v2.1.301, the same code produces a one-line field.

**3. Choose a height.** The field occupies the number of rows you set, capped at the height of the pane or band that contains it. Text longer than that scrolls inside the field while it has focus.

**4. Learn the terminal keys so you can tell your users.** Enter submits the field even when it has several rows. To start a new line, the user types a backslash and then presses Enter, or presses Shift+Enter in a terminal emulator that supports that combination. The Claude Code prompt uses these same keys. Up and Down move the cursor between the field's rows. Moving past the first row or the last row goes to the control before or after the field.

**5. Handle the text as one piece.** Both `onSubmit` and `onInput` get the entire text, with `\n` joining its lines. A three-line commit message arrives whole, with a `\n` between each line and the next.